`PreToolUse` and `PermissionRequest` hooks in Claude Code both had their interaction with failing permission checks changed in version 2.1.323 (November 12, 2026). If a `PreToolUse` hook returned "allow" and the tool's permission check then fails with an error, Claude Code decides the call as if no hook had answered. If a `PermissionRequest` hook rewrote the tool's input and the check fails on that input, Claude Code asks again, or refuses the call where nobody can answer.